**Q: Tool counts and durations in skill-creator's `grading.json`: where do they come from?**

Both come from other files. In Anthropic's skill-creator plugin (`anthropics/claude-plugins-official`), `grading.json` is the grader agent's output. Its `execution_metrics` object, which covers tool usage and output size, comes from `metrics.json`, the executor agent's output file. Its `timing` object, which covers wall clock timing, comes from `timing.json`.

The `timing` object has three fields, `executor_duration_seconds`, `grader_duration_seconds` and `total_duration_seconds`:

```json
"timing": {
  "executor_duration_seconds": 165.0,
  "grader_duration_seconds": 26.0,
  "total_duration_seconds": 191.0
}
```

In this sample the executor took 165.0 seconds and the grader 26.0 seconds, for a total of 191.0 seconds.